Ramp limits on the Claude API cap how fast an organization's token usage on a model can grow, so a sharp increase in usage can cause 429 errors. Every model has its own ramp limit, even when it shares rate limits with another model, as Claude Sonnet 5.6 does with Claude Sonnet 5.5. Heavy traffic should therefore be moved between models gradually.